**Q: How do I stop Claude Desktop on 3P from sending crash reports, and could those reports contain what my users typed?**

Set the managed-configuration key `disableEssentialTelemetry` to `true`. In Claude Desktop on third-party (3P), that key turns off crash, error, and performance reporting to Anthropic, which is on by default.

As for content, the reports carry diagnostic metadata and never prompts or responses. The key covers only this category. Product analytics has its own key, `disableNonessentialTelemetry`, and neither one affects how your inference provider handles conversation content. If you use the Enterprise Admin Console, you switch the telemetry categories on its **Telemetry & updates** page.